Adaptive thinking is the extended thinking mode in which Claude decides dynamically when to think and how much thinking a request gets. On the Claude API it is the recommended mode for Claude 4.6+ models, a group that includes Fable 5/5.1/5.2, Mythos 5/5.1/5.2, Opus 4.6 and later, and Sonnet 4.6 and later. In the Anthropic PHP SDK, the mode is selected through the `thinking:` argument of `$client->messages->create()`:

```php
thinking: ['type' => 'adaptive'],
```